**Q: Got a folder with my `SKILL.md` in it. Shortest Python to upload it as a custom skill?**

Use the `files_from_dir` helper from `anthropic.lib` in the Anthropic Python SDK, and pass its result to `client.skills.create`:

```python
import anthropic
from anthropic.lib import files_from_dir

client = anthropic.Anthropic()

skill = client.skills.create(
    files=files_from_dir("example_skill"),
)

print(f"Created skill: {skill.id}")
print(f"Latest version: {skill.latest_version_id}")
```

Here `example_skill` is the skill directory, holding `SKILL.md` and any supporting files. The returned object exposes two values worth noting. `skill.id` is the `skill_*` identifier that you reference when attaching the skill to an agent in Claude Managed Agents (beta), and `skill.latest_version_id` identifies the skill's latest version.